**The `description` field of a skill**

`description`, in the YAML frontmatter of `SKILL.md`, is the text that the agent's model (for example `claude-sonnet-5-5`) matches a request against when it decides whether to open the file. It should therefore read like a trigger, covering what the skill does and when to reach for it. This applies to repository skills in Claude Managed Agents (beta `managed-agents-2026-04-01`), discovered from GitHub repositories mounted on Anthropic-hosted `anthropic_cloud` environments.

```yaml
description: Audit an Anthropic Cookbook notebook based on a rubric. Use whenever a notebook review or audit is requested.
```